**Windsor.ai for CRM can only read HubSpot data, right? No writing?**

That is mistaken. In HubSpot, the Windsor.ai for CRM plugin for Claude can write as well as report. It creates, updates and upserts contacts (an upsert updates a record if it exists and creates it otherwise). It creates companies, tasks and notes, and it both creates and updates deals. The plugin's crm-manage skill makes confirmed changes in HubSpot through Windsor.ai, while a separate hubspot skill analyzes HubSpot CRM and marketing data.